**Does the versions list give me just numbers, or the whole agent configuration?**

*I expected `GET /v1/agents/{agent_id}/versions` to return a thin list like 1, 2, 3. Is the system prompt in there too?*

It is. In the example response for List Agent Versions, a beta Managed Agents endpoint of the Claude API, an item in `data` is a full agent object. It has `"type": "agent"` and an integer `version`, such as `1`.

The same object carries `id`, `name` and `description`; the configuration fields `model`, `system`, `tools`, `skills`, `mcp_servers`, `metadata`, `multiagent` and `execution_identity`; and the time fields `created_at`, `updated_at` and `archived_at`. The system prompt is the `system` string. In that example, `multiagent` and `archived_at` are both null.